**Decision guide: which log or setting to check**

The development Docker Compose stack of self-hosted Claude Managed Agents has several services, and the symptom tells you where to begin. Run these commands in the terminal reserved for `docker compose`.

**Did the server fail to come up at all?** Read `docker compose logs migrate`. The `migrate` container runs once to create the database tables, and the server waits for it to finish with exit status `0`.

**Does the readiness check answer `not_ready`?** Look through the answer for the check marked `failed`.

- If it is `upstream`, your Claude API key was rejected by the Claude API. Edit `ANTHROPIC_API_KEY` in `.env`, then run `docker compose up -d`.
- If it is `database`, there are two likely causes. The database may have refused the server's login, as it would with a wrong password, or a connection that was open has broken. The output of `docker compose logs -f cma-server` tells them apart. When the log points to neither, confirm that the server can reach the database.

**Does the agent reply while its tool call hangs?** Workers are the part of the stack that run each session in a sandbox container, and the sign here is that none is polling the environment. Their log is under the `sandbox` service:

```bash
docker compose logs sandbox
```

An exit message that mentions `CMA_DOCKER_SOCKET` means the worker couldn't reach the Docker daemon's socket. Give that variable your daemon's socket path in `.env`, and run `docker compose up -d` again.